A content-moderation team that sends the same long instructions with thousands of Claude requests has two ways to lower the bill, and it can use both together. One is asynchronous submission through the Message Batches API. The other is prompt caching, whose discount can stack with the batch discount. The team should budget for a range, because hits are best-effort: typical hit rates fall anywhere between 30 and 98 percent, varying with traffic patterns.